**Allow versus block: what omitted Claude Tag match fields become**

Allow entries and block entries get different defaults when they are added to a Bundle through the Claude Tag API, a beta for Claude Enterprise organizations. For an allow entry, an omitted `ports` becomes `443`, an omitted `methods` becomes `GET`, `HEAD` and `OPTIONS`, and an omitted `path_patterns` covers every path. For a block entry, the same omissions from `match`, the object that selects requests, mean every port, every method and every path.